**Q: A coworker says she's using Claude Sonnet 5.5 in the desktop app, but I haven't updated mine in a while. Which version of Claude Desktop brought that model in?**

Claude Desktop v2.9939.4, released on 2026-09-27, added support for Claude Sonnet 5.5. It was a general change to the app rather than one limited to the Code tab, Cowork or third-party deployments. That release bundled Claude Code version 2.1.284. If your installation is older, for instance v2.9939.2 from 2026-09-24, it predates the support, so update to v2.9939.4 or a later version before you look for Claude Sonnet 5.5.